The **Advanced** tab for a Slack channel in Claude's admin settings is where you copy the subject of that channel's Claude Tag agent, the string identifying the agent in its identity tokens. If the tab shows no subject, Cloud Audit Logs reveal it after a first token exchange with Google Cloud. Check that a subject starts with your **Subject prefix** (`wimse://identity.anthropic.com/org/<your organization ID>/agent/`) before adding it to an attribute condition, IAM grant or VPC Service Controls rule.